# A conversation about one shared `speed` setting

Two engineers maintain a Python library that adds `speed: "fast"` to every request. Their services are moving from Claude Opus 5 to Claude Fable 5.2 on several platforms.

**Ines:** The library also attaches the `fast-mode-2026-02-01` beta header. Do we strip it before launch?

**Tomas:** That can wait. Claude Opus 5 needs the header because its fast mode is a research preview. Claude Fable 5.2 accepts `speed: "fast"` in Messages API requests on the Claude API with no header, and requests that include it continue to work. Claude Mythos 5.2 also has fast mode in Messages API requests without it.

**Ines:** So the setting stays on everywhere?

**Tomas:** It stays for the Claude API and for Claude Models on Google Cloud, both the Anthropic managed and the Google managed offering. For the Google managed one, Google Cloud decides the prices.

**Ines:** And Claude in Microsoft Foundry?

**Tomas:** There the model ID selects fast mode, and support covers deployments hosted on Anthropic. We target a `claude-fable-5-2-fast` deployment and send no `speed` field.

```python
claude_api = {"model": "claude-fable-5-2", "speed": "fast"}
foundry = {"model": "claude-fable-5-2-fast"}
```

**Ines:** Our research agent runs on Claude Managed Agents, and its `model` object has `speed: "fast"`.

**Tomas:** Delete it when the agent moves to Claude Fable 5.2 or Claude Mythos 5.2. The other case for deleting it is a destination model that the "Availability of fast mode" list doesn't name. That list also shows each platform where Claude Mythos 5.2 has fast mode.

**Ines:** Then the library needs a per-platform switch, because one global default is wrong for Foundry and for Managed Agents.